**Leaving old accounts alone while stopping new ones**

A university department's administrator, Helen, knows that several researchers have long-standing personal Claude accounts on the department's email domain. She prefers not to pull them into the new Claude Enterprise organization, yet she doesn't want more of them appearing.

She can have both. Domain claiming, the optional and irreversible step that moves personal accounts on a verified domain into the organization, can stay off. Without it, the researchers' existing accounts remain outside the organization.

The setting that handles her second wish is restricted organization creation. It still stops new ones even when the domain isn't claimed. Administrators should therefore turn it on either way: it is useful without claiming, and it is one of the prerequisites if Helen later decides to claim the domain.